**Q: Which audit events tell me an admin changed our GitHub Enterprise setup in Claude?**

The Compliance API activity feed, `GET /v1/compliance/activities`, has three activity types for this. An admin creating a GitHub Enterprise (GHE) configuration produces `ghe_configuration_created`, editing one produces `ghe_configuration_updated`, and removing one produces `ghe_configuration_deleted`. All three include an `actor` and a `ghe_configuration_id` string that identifies the GHE configuration, so you can group the events by that ID to follow one configuration over time.

To narrow the feed, pass the types in the `activity_types[]` filter, which cannot be combined with `exclude_activity_types[]`:

```
GET /v1/compliance/activities?activity_types[]=ghe_configuration_created&activity_types[]=ghe_configuration_updated&activity_types[]=ghe_configuration_deleted
```